**The MCP notification system and consistency**

The notification system of the Model Context Protocol (MCP) supports consistency: it helps an MCP client, the component that obtains context from one MCP server for a host application, keep its view of that server's available capabilities up to date. In protocol version 2026-07-28, a subscribed client that receives `notifications/tools/list_changed` typically responds by sending `tools/list` to get the updated tools. Notifications help with consistency rather than guarantee it, since delivery is best effort and clients should also poll.